Judging how well frontier models handle long-running, real-world engineering problems is the job of Nate Schmidt, a Cursor engineer focused on evals and model behavior. He studies how models succeed, how they fail, and what makes a developer quietly switch away from one mid-task. Anthropic profiled him on July 17, 2026, in a customer story titled "Working at the frontier: How Cursor knew Claude Fable 5 was ready for the hardest 1% of problems."